**Q: I bound `app:toggleDiffNoiseFilter` in Claude Code to hide test files from the diff panel, and nothing happens. Is my config broken?**

Your config may be fine. That action reaches only Claude Code's earlier diff panel, not the one drawn by the built-in `cc-plugin-diff` mod. In fullscreen rendering, `/diff` opens the earlier panel after you disable `cc-plugin-diff` in `/plugin`.

Three actions share this limit, and none of them has a default key:

- `app:toggleReplTab` opens or closes the diff panel.
- `app:toggleDiffNoiseFilter` shows or hides test and generated files in the panel.
- `app:toggleDiffPreSession` expands or collapses the changes from before this session.

To use one, disable the mod and check that your binding in `~/.claude/keybindings.json` sits in a `Global` block, since all three are `Global` actions.